**Why a telemetry address with a password or `?` query is refused**

An address that includes a password or a `?` query is an example of one that Claude for Government products can't use for telemetry, and such addresses stopped being accepted in release 2026.09.02.1, which marked the change as breaking. A previously saved address escapes the check until someone next edits the setting, at which point it is examined. The setting in question is "Telemetry endpoint", found under Config > Compliance and telemetry.